**The `createMeeting` example for documenting Zoom scopes**

`createMeeting(userId, meetingData)` is the example function that the Zoom plugin's OAuth scopes-architecture guide uses to show its advice on documenting a function's required scope in a code comment. The guide is partner-built and lives in Anthropic's knowledge-work-plugins GitHub repository. The function creates a meeting for a user, and its comment names the needed permission in both of Zoom's scope formats, classic and granular:

```javascript
/**
 * Create a meeting for a user
 * Required scope: meeting:write:admin (Classic) or meeting:write:meeting:admin (Granular)
 */
async function createMeeting(userId, meetingData) {
  // ...
}
```